**Q: What did Anthropic change in skill-creator in March 2026?**

On March 3, 2026, Anthropic announced a set of enhancements to skill-creator, its tool for people who author Agent Skills. With the update, skill-creator helps authors write evals, which are tests that check Claude does what the author expects for a given prompt. It also runs benchmarks, helps catch regressions in a skill's quality, and helps improve the descriptions that determine when a skill triggers. Anthropic framed the goal as letting authors verify that their skills work and keep them working as models evolve.